A personal finance writer preparing an article on AI assistants needs an accurate count of what one add-on offers. Belvo MCP, a connector in the Claude marketplace that lets Claude use a person's own financial information, lists 19 tools, the named functions that it provides. Sixteen fall into groups marked by a prefix: six begin with `fiscal_`, six with `open_finance_`, two with `imss_` for Mexican IMSS records, and two with `inss_` for Brazilian INSS records. The remaining three carry none of those prefixes:

- `get_connection_link`
- `list_connections`
- `list_products`

The writer's sum is 6 + 6 + 2 + 2 + 3 = 19. Two of the three ungrouped names refer to connections and one refers to products. `get_connection_link` is the only one of the 19 whose name begins with `get`.